**Q: Xero P&L in month-end-prep: which call, what dates, cash or accrual?**

The call is `get_profit_and_loss`, run for the target month from its first day to its last. The Xero reference of the month-end-prep skill, in Anthropic's Small Business plugin, tells Claude to use accrual basis unless the owner runs cash. Four figures are taken from the report, the same ones as on the QuickBooks path: total revenue, gross profit, net income and total operating expenses. One caution applies to this tool name and the others in that reference. They come from the Xero connector's published surface, and each should be confirmed against the connected server before the first live close.